The Zoom plugin's RTMS reference, in the partner-built folder of anthropics/knowledge-work-plugins, gives four reasons why Zoom RTMS uses a signaling WebSocket and a separate media WebSocket. Separation of concerns means control logic doesn't interfere with media streaming. Independent scaling reflects that signaling and media servers scale differently. Fault isolation means media reconnection doesn't require re-authentication. Split mode support lets each media type have its own connection.